**Routines in Claude Code**

Routines is the former name of the Claude Code feature now called cloud scheduled tasks. The old name survives as a command alias. Typing `/routines` runs the same command as `/schedule`:

```
/schedule
/routines
```

When an older doc or a community post about Claude Code mentions routines, it means cloud scheduled tasks.